**Connecting and disconnecting `ClaudeSDKClient` (Python Claude Agent SDK)**

`ClaudeSDKClient`, the Python Claude Agent SDK client that keeps one session going across queries, supports two ways of managing its connection. Used as an async context manager, it has connection setup and teardown handled for you. The alternative is to call `connect()` and `disconnect()` manually. The context manager form looks like this:

```python
from claude_agent_sdk import ClaudeSDKClient, ClaudeAgentOptions

options = ClaudeAgentOptions(allowed_tools=["Read", "Edit", "Glob", "Grep"])

async with ClaudeSDKClient(options=options) as client:
    await client.query("Analyze the auth module")
```